`subject_prefix` matches a token's subject in an Anthropic federation rule, either alongside the `claims` map or in place of it. With Microsoft Entra managed identities calling the Claude API through Workload Identity Federation, a prefix containing all 36 characters of the object ID matches that subject alone. The reason lies in Entra's format: `sub` values for these identities are canonical GUIDs of fixed length. Exactness is a consequence of that subject format and is not something `subject_prefix` provides in general.